**Q: I always assumed Claude had two paid tiers, Pro and Max. A coworker mentioned something called Ultra yesterday. Is that a real Claude plan, or did she mix it up with another company's product?**

A: Your coworker has it right: Ultra is a real Claude plan. The Claude Help Center treats Pro, Max, and Ultra as a group of paid plans and puts all three in one collection, meaning a set of related help articles, titled "Pro, Max, and Ultra plans". That collection holds 16 articles. Ten of them sit under General, three under Pro plan, two under Max plan, and one under Ultra plan. To read about Ultra specifically, open the Ultra plan group inside that collection.